For listing a user's chat sessions in Zoom Team Chat, the Zoom plugin in `anthropics/knowledge-work-plugins` gives the granular OAuth scope `team_chat:read:list_user_sessions`, in plain or `:admin` form. The other session endpoint adds or removes a star on a channel or contact user, and its scope name does not mention stars at all. That operation is an update, also offered with an `:admin` variant, and its scope is `team_chat:update:chat_control`.